The `/build-zoom-meeting-app` skill, from the partner-built Zoom plugin for Claude, lists "Using Video SDK for normal Zoom meeting embeds" first among its common mistakes. According to the skill, actual Zoom meetings belong on the Meeting SDK. Its workflow has Claude confirm at the outset whether the user wants a Zoom meeting or a custom video session, and then route to the Meeting SDK when real Zoom meetings are what the user needs.